The message `` `thinking` or `redacted_thinking` blocks in the latest assistant message cannot be modified `` identifies a Claude API request failure. It arrives with HTTP status 400, and its error type is `invalid_request_error`. The situation to associate with it is continuing a conversation after a tool call. Seeing it there means the application altered the assistant's thinking blocks before returning them, and the remedy is to resend the full assistant message as it was received.